**`workflow_run.status_ended`**

`workflow_run.status_ended` says that a workflow run has ended. In Claude Managed Agents (beta), a workflow run is one execution of a program that an agent writes to run many agents and combine what they return. This event is always the last of the run's `workflow_run.*` events. It includes `result` (`Result` in C# and Go), which tells you how the run ended, for example `{"type": "completed"}`.